**Decision guide: which defense fits which input in a Claude API agent with async tools**

Async tools return results that can arrive long after the call, which gives fake text a chance to pose as a result. Match each situation to its defense.

**Does the tool need a payee, address or URL?** Don't use the value as it appears in Claude's call. Either accept an ID and look the value up, or check the value against a list that you keep. A Python `issue_refund(refund_id)` function shows the first option: it returns `status: "failed"` when the ID isn't in a store that only the approval system fills. Otherwise it pays once, with the amount and payee from its own record, and returns `status: "completed"`. The loop places `status` and `content` in the call's `tool_result` block.

**Does a result carry third-party text?** Have your code name the origin in that result, for example by saying that the text is the body of an email from an outside sender.

**Must Claude see that text exactly?** If not, escape it first: `<` becomes `&lt;` and `>` becomes `&gt;`. If so, as with source code that Claude edits, leave it unescaped.

**Did a risky call follow a `user` message containing only late results?** You can send such a message after Claude ends its turn, but the user didn't write it, so it approves nothing.

**Is any exposure left after all this?** Yes. Checks in your code hold against injected tool output, but that output can still sway the choice among approved steps or listed values, and the timing. Origin labels, escaping and untrusted handling shrink that exposure and don't close it.